**Do I need to restart pods when the Kubernetes token rotates?**

*Kubernetes replaces the projected service-account token on disk from time to time. I assume the Anthropic client loads it once at startup, so I was going to schedule restarts. Is that needed?*

Restarts aren't necessary. With Workload Identity Federation, which swaps an identity provider's JWT for a short-lived Claude API token, the Anthropic SDK opens the file named by `ANTHROPIC_IDENTITY_TOKEN_FILE` again for every token exchange. Whatever JWT the file holds at that time is the one presented, so rotated projected tokens are picked up automatically.

Kubernetes service-account tokens fit this behavior: they rotate well ahead of the time in their `exp` (expiration) claim, and the SDK finds the replacement at its next exchange.